**Worked example: planning a lighthouse with House Blueprints for Minecraft**

Suppose a Minecraft player wants a lighthouse and has no design for it yet. The player has added House Blueprints for Minecraft, a plugin from the Claude marketplace on claude.com, and tells Claude that a lighthouse is what they want to build. A lighthouse is one of three example builds that the plugin's listing names, along with a cottage and a castle.

This request fits the stated purpose of house-blueprints, a component of the plugin. That component is meant for use when someone wants to build something in Minecraft and needs an idea, a design, a blueprint, a layer-by-layer plan, a block or material list, or a schematic for it. A starter house is one example in the component's own description.

In return the player gets a plan to build from, and the listing describes four things in it. There is a picture. There is a list of the blocks. Every layer is given, starting at the ground and going up. The plan also comes with a schematic file, which is for Litematica or WorldEdit.

The lighthouse plan comes from an unofficial product. By the listing's own statement, the plugin is not an official Minecraft product, and Mojang and Microsoft have neither approved it nor are associated with it.